# Mods API calls as events in Claude Code

A Claude Code mod is a plugin whose JavaScript or TypeScript hooks module registers hooks on events. Besides calling the mods API through `$`, a mod can intercept calls to it, because most API methods double as events. An event's name joins the namespace and the method, which gives names like `fs.read`, `model.complete` and `ui.open`.

The `OpEventOf` type in the type declarations for your build is the list to check. A hook on an event listed there has three possible return values: `next(e)`, `{ deny: reason }`, or `{ value }`.

## Who made the call

Other installed mods are not the only callers. Some of these events fire for actions that Claude Code takes itself, and in that case `next.origin.plugin` is `engine` and `next.origin.tier` is `core`. Built-in mods trigger them with their own calls as well. For that reason a hook reads `next.origin` before it refuses anything.

The `http.fetch` event shows the distinction. An origin of `{ plugin: 'engine', tier: 'core' }` there identifies a request from Claude Code, such as a model request, as opposed to a mod calling `$.http.fetch`. Those engine events need Claude Code v2.1.321 or later. In sessions where the built-in guard is loaded, they reach a hook only if the mod counts as the organization's.

## Skipping other hooks

With `next.to`, a hook skips hooks that belong to other mods. Only a mod running in the `prepend` or `append` tier may call it, and the scope of `prependPlugins` or `appendPlugins` tells you who can place a mod in that tier. To learn which tiers each one can skip to, search the type declarations for `type Next<` and read its `to` entry.